**Anthropic-built plugin marketplaces**

Anthropic-built marketplaces are ready-made plugin collections for functions such as legal and finance, available to Claude Team and Enterprise organizations that have Cowork and Skills enabled. To add one, open Organization settings > Plugins & skills and go to the "Marketplaces" tab. Click "Add," select "Add marketplace," select "Browse Anthropic sources," and click "Add" on each marketplace that should appear for everyone in the organization. These marketplaces carry readable names, like "Knowledge Work," in place of the underlying repository slug.